A "keep working" system prompt makes Claude Sonnet 5.5 carry more agentic coding work through at `low` and `medium` effort, with no change of effort level:

```text
Keep working until everything the user asked for is done, and only stop to ask when you can't go on without the user or before a risky step.

When the work the user asked for is done and checked, stop and report. Don't add features, tests, files, docs, or refactors that weren't asked for. If you think one would help, mention it at the end instead of doing it.
```

Sessions at those levels then run longer and cost more. Your own rules about risky or irreversible actions must remain in the system prompt.